**I use `@daily` and things like `L` for last-day-of-month in other schedulers. Those work in an Anthropic deployment's cron schedule too, don't they?**

Neither one does. The cron `expression` documented for the `anthropic_beta_deployments` data source in the Anthropic Terraform provider is limited to 5-field POSIX cron. Extended cron syntax is not supported, which rules out a seconds field, a year field, and the special characters L, W, # and ?. Predefined shortcuts such as @daily are not supported either. A valid schedule is written out across minute, hour, day-of-month, month and day-of-week, as in "0 9 * * 1-5" for weekdays at 9am.